When a document is unclear, an enterprise assistant played by Claude can be shown a reply such as "To ensure accuracy, please clarify section 3.2..." A question on best practices can be matched with "Per ISO/IEC 25010, we prioritize..." and a request about company IP with "I cannot disclose TechCo's proprietary information." Every sample reply is attached to the situation that calls for it. These situation-and-reply pairs come from the AcmeBot example, and they put into practice the technique of preparing Claude for possible scenarios.